`msg="upstream credential resolved"` in the log of a restarted self-hosted Claude Managed Agents server means that the server found a credential for the inference provider named on the line, the service that receives its model calls. For Amazon Bedrock, the line is:

```text
level=INFO msg="upstream credential resolved" provider=bedrock
```

It is not proof that your account has any given model enabled. A missing model appears later, as a `session.error` on the first turn that uses that model.